A language-learning app has a live tutor chat built on Claude, with replies that appear word by word. The developer now wants to pre-generate fifty thousand practice dialogues overnight at a lower price, and his first idea is to copy the chat's request settings unchanged.

The overnight work fits the Claude Message Batches API, which handles Messages API requests asynchronously at 50% of standard prices, but the copied settings need a check first. A batch request can't set any of these:

- `stream`
- `speed`
- `fallbacks`
- `max_tokens: 0`

Async tools are also unavailable in a batch, which means the wait tool and the `status` field on a `tool_result`.

He removes `stream` and any other listed item from the dialogue requests, and gives each a nonzero token limit, such as `MaxTokens: 16000` in the Go SDK. Most other features, including vision, tools and caching, carry over.